Two lines and then no error: that is a passing Docker Compose test of a self-hosted Claude Managed Agents backup. The lines are `DROP DATABASE` and `CREATE DATABASE`. An error after them calls for fixing the cause and rerunning the load command unchanged; that command begins with `DROP DATABASE IF EXISTS`, which clears the previous attempt. Once testing is over, this command deletes the `_restored` database:

```bash
docker compose exec -T postgres sh -c 'psql -U "$POSTGRES_USER" -d postgres -c "DROP DATABASE ${POSTGRES_DB}_restored"'
```